A car-wash chain's monthly review runs as three chained jobs: one examines sales figures, one builds slides, and one applies the chain's house rules. Glue code shuttles results between them.

A single Messages API request on Claude Platform can combine several Agent Skills, which are folders of instructions, scripts and resources. List them in `container["skills"]`, each with `type`, `skill_id` and `version`, mixing Anthropic's pre-built `xlsx` and `pptx` with a custom upload. Skills run through code execution, so the request includes that tool. In the Python SDK:

```python
client = anthropic.Anthropic()

response = client.messages.create(
    model="claude-opus-5-6",
    max_tokens=4096,
    container={
        "skills": [
            {"type": "anthropic", "skill_id": "xlsx", "version": "latest"},
            {"type": "anthropic", "skill_id": "pptx", "version": "latest"},
            {
                "type": "custom",
                "skill_id": "skill_01AbCdEfGhIjKlMnOpQrStUv",
                "version": "latest",
            },
        ]
    },
    messages=[
        {"role": "user", "content": "Analyze wash sales and create a presentation"}
    ],
    tools=[{"type": "code_execution_20250825", "name": "code_execution"}],
)
```